Farah maintains an open-source plugin marketplace for Claude Code under her own GitHub account. She wants testers who follow her VS Code install link to use a particular release tag of that marketplace, and so far she has been explaining the tag in a separate message.

The Claude Code VS Code extension's `install-plugin` URL can carry the pin itself. For a marketplace outside the `anthropics` GitHub organization, she appends `%23` followed by the branch or tag name to the `marketplace` value. With a tag called `v1`, the link takes this shape:

```text
vscode://anthropic.claude-code/install-plugin?plugin=my-plugin&marketplace=owner/repo%23v1
```

Here `my-plugin` stands for the plugin's name as her marketplace lists it, and `owner/repo` stands for her marketplace's source. A branch name goes in the same place as the tag.